Four is the number of loop patterns in Claude Code, according to Anthropic, and picking the right one depends on the job at hand. A session that explains how every one of those patterns operates, what it is suited to, and how to decide between them for a given task is available on demand. That session is the Anthropic webinar "Startup Builds: Getting Started with Loops," presented by Mark Nowicki of the Applied AI team.